**Terraform habit says storage config lives at the account level. Same for the EFS retention bucket on Bedrock?**

No. With Enterprise Frontier Safeguards (EFS) on Amazon Bedrock, a platform saves the bucket and KMS key on each end customer's project, never on its own account. Every end customer who uses EFS has a separate Bedrock project, so the command runs once per project:

```bash
aws bedrock put-project-data-retention-storage \
  --project-identifier "$PROJECT_ID" \
  --model-provider anthropic \
  --storage-destination customer_managed \
  --storage-configuration "kmsKeyArn=arn:aws:kms:us-east-1:111122223333:key/1234abcd-12ab-34cd-56ef-1234567890ab,s3BucketArn=arn:aws:s3:::amzn-s3-demo-bucket,s3BucketOwner=111122223333" \
  --region us-east-1
```

The storage configuration has three values: the key's ARN in `kmsKeyArn`, the bucket's ARN in `s3BucketArn`, and an account ID in `s3BucketOwner`. That last value identifies whichever AWS account owns the bucket.